An agent in a self-hosted Claude Managed Agents (beta) sandbox might run a `bash` command that reaches a custom tool's credentials or code on the same host as the worker, without calling that tool. Anthropic cannot block this route, whether it is taken by `bash` or by other code on the host. The control a developer might expect to apply is the custom tool's permission policy, but its job is deciding whether a tool call made by the model runs.